**Decision guide: how much to trust an item in a reg-feed-watcher digest**

The `reg-feed-watcher` skill (regulatory-legal plugin, anthropics/claude-for-legal) reports new regulatory developments and instructs Claude to label each citation and item by origin. A reviewing lawyer can work through these questions.

**Does the tag contain `verify`?** Items marked `[web search — verify]` or `[model knowledge — verify]` carry higher fabrication risk than tool-retrieved items, according to the skill, and should be checked first. Retrieved items show `[Federal Register]`, `[<regulator> RSS]`, `[CourtListener]` or the specific MCP tool name, while pasted items show `[user provided]`. The skill forbids stripping or collapsing these tags.

**Is there a `[secondary source]` tag?** Commentators and aggregators such as IAPP, FPF, Hogan Lovells, Covington, Lexology, JD Supra, Artificial Lawyer and LawSites report on regulatory action without being its origin. Their items carry this tag alongside the feed name, and when they describe a regulator action they come with a "Trace to primary" note pointing to the regulator's site. Such an item is not to be rated "Always material", a tier on the user's materiality scale, on its own strength; it drops one tier until the primary source is located.

**Did a watched regulator return little or nothing?** The "No silent supplement" rule applies. Claude is told to report what the pull found and stop, without filling in from web search or model knowledge unasked. The user picks one of four options:

1. Broaden the date window.
2. Try a different feed or MCP.
3. Search the web, with results tagged `[web search — verify]` and checked against the issuing authority's website before relying on them.
4. Stop.

The skill's reason is that a lawyer decides whether to accept lower-confidence sources, and Claude does not decide for them.